A team is moving its market-research agent from a hand-written Messages API loop to Claude Managed Agents. In the old loop, each request told Claude how many tokens the whole job could use. The team now wants to keep spending under control after the move and looks for the same setting.

The old setting was a task budget: an advisory token allowance for a full agentic loop, sent in `output_config.task_budget` with the beta header `task-budgets-2026-03-13`. Task budgets are not available in Claude Managed Agents, so that setting does not carry over.

To cap spend in Managed Agents, the team uses session budgets instead. The choice follows the API: an agent running on the Messages API with a supported model can use task budgets in beta, and an agent running on Managed Agents uses session budgets.